Priya maintains a tutoring app, and her embedded video lessons stopped working after a weekend of changes. She is about to start stepping through code line by line, but she would rather rule out the ordinary causes first.

The document for this moment is the Meeting SDK React Native 5-Minute Preflight Runbook. It belongs to the partner-built Zoom plugin for Claude, a plugin for planning, building and debugging Zoom integrations. Its own instruction on timing is short: "Use this before deep debugging." It applies to Zoom Meeting SDK integrations written in React Native, which is Priya's case.

She finds it in the GitHub repository anthropics/knowledge-work-plugins, at this path:

```
partner-built/zoom-plugin/skills/meeting-sdk/react-native/RUNBOOK.md
```

She works through that file first and saves the detailed debugging session for afterward.